When dependency updates from a bot such as `renovate[bot]` fail their checks and you want Claude to attempt the fix, the setup has a repository part and a settings part. In a github.com repository, the bot goes into `.claude/skills/steward/SKILL.md` on the default branch. Then someone with the Owner role or the Claude Ship Admin permission selects **On** or **On (including drafts)** for **Steward** and reviews **Runs for**. A trial on one of the bot's pull requests finishes the job. This sequence is how PR Steward gets enabled for a bot.